**Q: I'm new to the Finance plugin in Claude Cowork and two of the skills both mention variances. Which one explains why we missed plan, and which one gives me the statements?**

Use `/variance-analysis` for the "why." That skill decomposes financial variances into drivers and provides narrative explanations and waterfall analysis. Use `/financial-statements` for the statements themselves: it generates the income statement, balance sheet and cash flow statement, with period-over-period comparison and variance analysis included. The overlap you noticed is real, since both deal with variances. The difference is that `/financial-statements` produces the three statements with comparisons, while `/variance-analysis` breaks the variances down into what drove them.